A marine biologist has been picking up AI tips from labmates in passing: one trick for literature searches, another for plotting code. Nothing connects, and she wants an ordered path instead of scraps of advice. She also wants to know how many hours to block out before field season starts.

AI Fluency for Scientists, a course on Claude Academy that is currently in beta, fits this need. It is a structured program that teaches scientists how to approach their work in an AI-fluent way. The course has 40 lessons and takes about 3 hours in total, so she can finish it in an afternoon or spread it across several days. If she hoped to add a credential to her profile, she should know that the course awards no completion badge.